An organization that wants Claude Code users to get plugins from Anthropic's official marketplace, and from no other marketplace, needs an allowlist with one entry. The administrator writes the following in `managed-settings.json`:

```json
{
  "strictKnownMarketplaces": [
    { "source": "github", "repo": "anthropics/claude-plugins-official" }
  ]
}
```

The key, `strictKnownMarketplaces`, is available in managed settings only and limits the sources users can add and install from. The `github` entry names the official marketplace's repository, `anthropics/claude-plugins-official`.